An identity engineer who just joined a shipping company is debugging connector sign-ins and doesn't know where to look first. For some connectors, the company's own identity provider seems to vouch for users; for others, its logs show nothing at all.

The `managed_auth_mode` field in Claude's Compliance API settles who does the vouching. It appears on two activities in `GET /v1/compliance/activities`, both about enterprise managed authorization (auto-connect) for MCP servers: `mcp_server_managed_auth_issuer_registered` and `mcp_server_managed_auth_token_exchanged`.

The value "claude" means Claude-issued auth, where Claude issues the identity assertions that are presented to the MCP server's authorization server. The value "sso" means IdP-managed auth, where the organization's identity provider issues them. She filters `activity_types[]` on those two types and sorts connectors by mode, knowing that only the "sso" ones get their assertions from the company's identity provider.